The user interaction model for tasks is left open in the Model Context Protocol (MCP) proposal SEP-1686, created on 2025-10-20. Tasks are durable state machines that let the sender of a request poll its state and fetch its result later. The protocol does not mandate how they appear to users, and an implementation may expose them through any interface pattern that suits its needs. SEP-1686 has Final status and stands as a historical record of the experimental tasks feature in the `2025-11-25` specification, without later protocol changes.